Overnight, the eval score for a Claude-powered SQL helper leapt far beyond anything earlier runs had shown, after a one-line prompt edit. The developer is about to announce it in the team channel.

A too-good-to-be-true eval number should be treated as a measurement bug until a manual cross-check says otherwise. For the SQL helper, the cross-check is to recompute the score from the per-instance values in `results.jsonl` and compare it with the aggregate the harness reported, since mean-versus-sum mixups and similar errors can look just like a breakthrough. He should also write the cross-check into the process as a standing step. Otherwise the team finds such bugs only through a lucky catch, when a number happens to look strange enough to prompt a second look.